# Style Rules for the `@` Character in `ant` Shell Scripts

The Anthropic CLI (`ant`) gives `@` a special meaning when it builds Claude API requests. In a stdin body or a structured flag value, a string that opens with `@` names a local file whose contents take the string's place. These rules keep scripts consistent.

**Rule 1: Leave binary files unencoded.** `ant` applies base64 to a binary file automatically, so a PDF is referenced directly from a document block in the `--message` value of `ant messages create`:

```
{type: document, source: {type: base64, media_type: application/pdf, data: "@./scan.pdf"}}
```

**Rule 2: State the encoding when it must be fixed.** Two longer prefixes override the automatic choice. `@file://` makes `ant` inline the file as text, and `@data://` makes it send base64.

**Rule 3: Escape an `@` that is real content.** A string that merely begins with the character, such as a handle or a mention, would otherwise be replaced by the contents of the file that it names. Write `\@`, either without quotes or within single quotes:

```sh
ant beta:agents create --name "Researcher" --model '{id: claude-sonnet-5-6}' <<'YAML'
system: '\@mentions in a request are the names of teammates.'
YAML
```

**Rule 4: Omit `@` on flags built for paths.** Some flags natively expect a file path and take it bare. `--file` on `ant files upload` is one of them:

```sh
ant files upload --file ./scan.pdf
```

The same PDF thus appears as `"@./scan.pdf"` when its bytes are inlined into a message and as `./scan.pdf` when it is uploaded.